**Troubleshooting Claude Code Review setup**

These entries cover problems an Owner or Claude Ship admin may meet while enabling Code Review, Claude's review of GitHub pull requests, in **Organization settings > Claude Ship** on claude.ai.

*A repository is missing from the Add a repository dialog.* Search for it in the dialog first. If it still doesn't appear, install the Claude GitHub App, because the list is limited to repositories the app can access. With an empty list, **Install GitHub App** is a button in the dialog itself. With some repositories already showing, open the dialog's GitHub organization filter menu and find the option at the bottom. An Owner of the GitHub organization has to do the install.

*A repository can't be added.* Check which GitHub account is connected to Claude. That account must have write access to each repository you add.

*The last dialog was dismissed.* Leaving **Choose what Claude does on these repositories** by any route other than **Turn on** doesn't discard your selection, and the repositories remain added. Use the switch under **Review** again to turn Code Review on.

*It's unclear whether setup worked.* Open a test pull request in an added repository and make sure it is ready for review. Within a few minutes, a check run called **Claude Code Review** should show up. For a repository whose setting is **Manual (@claude review)**, reviews run on request, so start the first one with this comment on the pull request:

```
@claude review
```